An expected `null` acts as a wildcard in the deep-subset matching of the Anthropic SDK accumulator fixtures, the comparison between an expected message and the message accumulated from a stream. It matches any encoding of "no value". The fixtures' README lists three such encodings: JSON null, an absent key, and a language's zero value.